`meeting.rtms_started`, `webinar.rtms_started` and `session.rtms_started` are the three webhook events that Zoom sends when RTMS, its media streaming flow, starts. The first comes from Meetings, the second from Webinars and the third from Video SDK sessions. The lifecycle guide in the partner-built Zoom plugin for Claude collects them in one list so that a single handler can match any of them:

```javascript
const RTMS_EVENTS = ['meeting.rtms_started', 'webinar.rtms_started', 'session.rtms_started'];
```